**Worked example: computing a portable model set for Resumable Messages**

A library author wants defaults that work with the Resumable Messages beta on several clouds. The feature, part of the Messages API, resumes a paused long response using a resumption token. Four platforms offer it with four different model lists, so the author intersects them in Python, using display names.

```python
core = {"Opus 5.5", "Opus 5", "Opus 4.8", "Sonnet 5.5", "Sonnet 5", "Haiku 5.5"}

bedrock = core | {"Fable 5.1", "Fable 5", "Mythos 5.1", "Mythos 5"}
bedrock_runtime = core | {"Fable 5.2", "Fable 5.1", "Fable 5", "Mythos 5.2", "Mythos 5.1"}
platform_on_aws = core | {"Fable 5.2", "Fable 5.1", "Fable 5", "Opus 5.6", "Sonnet 5.6"}
foundry_azure = core | {"Sonnet 5.6"}

everywhere = bedrock & bedrock_runtime & platform_on_aws & foundry_azure
non_bedrock = platform_on_aws & foundry_azure
```

`everywhere` equals `core`: Claude Opus 5.5, Claude Opus 5, Claude Opus 4.8, Claude Sonnet 5.5, Claude Sonnet 5 and Claude Haiku 5.5 are the six models shared by Amazon Bedrock, Amazon Bedrock (bedrock-runtime), Claude Platform on AWS and Microsoft Foundry (hosted on Azure).

`non_bedrock` has seven members and is identical to `foundry_azure`. Azure-hosted Foundry adds only Claude Sonnet 5.6 to the shared six, and includes nothing from the Claude Fable or Claude Mythos families. Claude Sonnet 5.6 drops out of `everywhere` because the two Bedrock lists lack it.

Model names alone don't settle availability. The sets can't express that both Bedrock offerings leave out AWS GovCloud, or that bedrock-runtime accepts the beta through InvokeModel and not through Converse. The author records those two conditions next to the defaults.